**Longest-first ordering of cache TTLs**

Longest-first ordering is a constraint on prompt caching in a single Claude API request. A TTL is a cache entry's lifetime, either 5 minutes or 1 hour, and all 1-hour entries must sit earlier in the prompt than any 5-minute entry. The request below complies: the system block is marked for an hour, and the automatic breakpoint on the tail keeps its 5-minute default. Swapping the two lifetimes would violate the rule.

```json
{
  "system": [
    {"type": "text", "text": "<handbook>", "cache_control": {"type": "ephemeral", "ttl": "1h"}}
  ],
  "cache_control": {"type": "ephemeral"}
}
```